Midway through a refactoring conversation in Claude Code, Jamal completes his company's sign-in and sees `couldn't load your organization's managed settings`. He starts copying his messages into a text file, expecting to lose the thread.

His company uses Claude apps gateway, a service it runs that signs developers in and delivers settings to their machines. When this message appears after a gateway sign-in, Claude Code names the reason, restarts in place, and resumes the conversation. Jamal can read the stated reason and continue where he left off.

The exception is a session that can't restart, for example a background session. There Claude Code ends the session instead of resuming it. It keeps the gateway sign-in when it does so, which means Jamal would still be signed in afterward.